**Q: How many findings go in a session-report page, and what are the percentages a share of?**

The session-report skill in Anthropic's `anthropics/claude-plugins-official` repository tells Claude to fill the template's `<!-- AGENT: anomalies -->` block with 3–5 findings about Claude Code usage, each one line long. Figures are expressed as a percentage of total tokens wherever possible. The total is computed from two fields in the `overall` section of the analyzer's JSON:

```
total = overall.input_tokens.total + overall.output_tokens
```

So when a finding gives a project's share as a percentage, the denominator is input tokens plus output tokens as reported in `overall`.